The developer of a travel-itinerary agent maintains a hand-written paragraph in the system prompt that lists which folders hold traveler notes and what each is for. It goes stale whenever a folder changes.

With memory stores in Claude Managed Agents (beta), collections of text documents that persist across sessions and are mounted into the sandbox, that paragraph is generated automatically. For each attached store, a short description is added to the system prompt. It covers five things: the display name, the mount path, the access mode, the store's `description`, and any `instructions` supplied for the session.

She can delete her paragraph and put the effort into those inputs. A clear `description` at store creation says what the store contains, and `instructions` on the `memory_store` entry in `resources` says how to use it in this session.